**What an MCP log message must and may contain**

Severity and content are the two things that every Model Context Protocol (MCP) log message has to state. Severity goes in `level` (a `LoggingLevel`), and content goes in `data`. A server can add the name of the issuing logger in `logger` and metadata in `_meta`, or skip both. Together these four fields make up the params of `notifications/message`, a type called `LoggingMessageNotificationParams`, which protocol version 2026-07-28 deprecates.

```json
{
  "level": "error",
  "logger": "database",
  "data": {
    "error": "Connection failed",
    "details": { "host": "localhost", "port": 5432 }
  }
}
```